**More than one managed source on a Claude Code machine**

An organization may end up delivering policy to one machine through several routes at once, such as server-managed settings from claude.ai and a managed settings file. Claude Code then has to either pick one source or combine several. Picking one is the default behavior, named `"first-wins"`, while combining is named `"merge"` and needs v2.1.242 or later. Each uses the same priority order for sources. The key that holds this choice is `managedSourcesBehavior`.